When a clinical trial protocol is revised, three things can be recorded about the change: which parts were affected, what the revisions were, and why they were made. These correspond to the columns Affected Section(s), Summary of Revisions Made, and Rationale. In Anthropic's anthropics/healthcare repository, the clinical-trial-protocol skill's template `FDA-Clinical-Protocol-Template.md` puts these columns in a title-page table placed after the version number and date, headed "Summary of Changes from Previous Version."